# Troubleshooting: a Claude Code shortcut misbehaves in my terminal

Keyboard shortcuts in Claude Code may vary by platform and terminal. The symptoms below each have a known cause.

**`Alt+B`, `Alt+F`, `Alt+D`, `Alt+Y`, or `Alt+P` doesn't work on macOS.**
These Option/Alt shortcuts need Option configured as Meta in the terminal's settings. A working `Option+T` is not evidence that the setting is on, because that shortcut toggles extended thinking without it.

**`Ctrl+V` doesn't paste an image on WSL.**
The terminal may be intercepting the key. WSL has both `Ctrl+V` and `Alt+V` bound, so switch to `Alt+V`, which is also bound on Windows. In iTerm2, `Cmd+V` pastes images. A successful paste puts an `[Image #N]` chip at the cursor for positional reference in the prompt.

**`Ctrl+Enter` behaves like plain `Enter`.**
Terminals that don't report extended keys deliver it that way. Use `Ctrl+X Ctrl+S`, which works in any terminal. Both shortcuts send queued messages and the current draft right away, and both require Claude Code v2.1.275 or later.

**The send-now key only queued my command.**
That is expected in shell mode, the input mode for `!` commands.

**The display is garbled or partly blank.**
Press `Ctrl+L` to force a full terminal redraw. Your input and the conversation history are kept.

**I pressed `Ctrl+Z` and landed in my shell.**
Claude Code is suspended, so resume it from the shell:

```
fg
```

Suspending with `Ctrl+Z` is available on Unix only.